**Three apps, three wishes, no closing `assistant` message**

One app wants JSON matching a schema from Claude Haiku 5.5, another wants a bulleted summary, and a third wants replies without an introduction. All three end `messages` with a `user` message in their Messages API requests. The first turns to structured outputs. The second explains its format in the system prompt (`system`), and the third uses the system prompt to request a direct answer. These are the alternatives to a prefill, the trailing `assistant` text that Claude Haiku 5.5 rejects with a 400 error.